Deepa looks after shared build machines and wrote a cleanup script that sends all normal and error output to a log file. She added a line to clear her coding assistant's local data, and the log showed a refusal where she expected a cleanup.

Her line ran `claude purge`, Claude Code's command for clearing local data. That command can't prompt when its streams are piped or redirected. It reports one of two messages, depending on which pair of streams is affected:

- `Claude Code can't show a prompt here: stdout and stderr are both piped or redirected`
- `Claude Code can't prompt here: stdin and stdout are both piped or redirected`

Stdin is the command's input, stdout its normal output and stderr its error output. Deepa's logging redirected stdout and stderr together, which matches the first message. Running `claude purge` in a terminal without those pipes or redirections removes the condition.